While tuning a recipe-planning server, Oskar decided to nudge the model along. After running the pantry lookups it asked for, he appended a line of text, "Now suggest three dinners", to the same message that carried the lookup results.

His server relies on tool use within Model Context Protocol (MCP) Sampling, in which a server asks the client's LLM for completions and may supply a `tools` array. The extra line breaks a MUST rule in the 2026-07-28 specification. When a server replies to a result with `stopReason: "toolUse"`, its `user` message has to contain tool results only, with no text, image, audio or other content type mixed in. Each result also needs a `toolUseId` matching its tool call. Oskar should remove the text block from that message.

As of `2026-07-28` Sampling is deprecated: new implementations SHOULD NOT adopt it, and existing ones SHOULD move to direct LLM provider APIs.